**Q: The service my agent calls reads its key from a request header. Is there a way to say that the vault secret may go in headers but not in the payload?**

Yes, set `injection_location` on the `environment_variable` credential when you call the Claude API's beta endpoint `POST /v1/vaults/{vault_id}/credentials`. This optional object controls where in the agent's outbound request the secret value may be substituted for its placeholder. It has two optional booleans: `body` covers the placeholder appearing in the request body, and `header` covers it appearing in a request header value.

```json
{
  "auth": {
    "type": "environment_variable",
    "secret_name": "EXAMPLE_API_KEY",
    "secret_value": "YOUR_SECRET",
    "networking": {
      "type": "limited",
      "allowed_hosts": ["api.example.com"]
    },
    "injection_location": { "header": true, "body": false }
  }
}
```